**Q: What did Claude Fable 5.1 score on SWE-bench Pro, and what did it cost?**

Claude Fable 5.1 solved 92.3% of problems for $1.19 USD per solved task in Anthropic's measurement. The figure comes from a single run at the model's default effort on August 26, 2026. It is counted over 478 problems from Anthropic's subset of SWE-bench Pro, a benchmark of long-horizon software engineering tasks. Those are the same 478 problems used for the Claude Opus 5.5 comparisons.

The cost follows customer metering, in which each request's prior prompt is priced as a cache read and its new tokens as a 5-minute cache write. Because the subset was chosen for compatibility with Anthropic's evaluation harness, the 92.3% isn't comparable to the public leaderboard.